Which API key should a retry use? A developer of a car-dealership inventory assistant picks whichever key has been idle longest. After Claude refuses a request, the resend to a second model sometimes fails with `fallback_credit_token: does not belong to this workspace` and sometimes with `fallback_credit_token: does not belong to this organization`.

The token comes from fallback credit, in beta on Claude Platform under the `fallback-credit-2026-07-01` header. Redeeming it spares the dealership from paying to cache the conversation a second time, provided the retry comes from the right place.

Each message has its own fix. For the workspace error, send the retry from the workspace that got the refusal. For the organization error, send it with the same credentials as the refused request. Storing the original credentials alongside the token, and skipping key rotation for these retries, handles the problem. The token expires after 5 minutes.